For outcomes, the API support listing has a single row: Managed Agents, status beta, all models. That row applies to three platforms, namely the Claude API, Claude Platform on AWS, and Claude Models on Google Cloud (Anthropic managed). Outcomes are the Claude Managed Agents feature that states what a finished result looks like and lets the agent iterate toward it, and on each of those platforms the Managed Agents API is the way to reach them.